Consultants who help organizations roll out new software often ask the same thing: do the executives who approved the tool use it themselves? A change-management adviser preparing a talk on universities might look for a case with a count attached. Anthropic's case study of Syracuse University gives one. Of the 139 members of the university leadership team, 123 were active users of Claude. The university, a private research institution in New York with more than 20,000 students, had licensed Claude for all students, faculty and staff in October 2025. The case study says adoption reached the top of the organization and reads the figure as a signal of top-down institutional commitment.